**Q: Can I call my Agent Skill `claude-tools`? Or just `utils`?**

Neither is a good choice, for different reasons. `claude-tools` contains a reserved word: the `name` field in a Skill's `SKILL.md` frontmatter cannot include `claude` or `anthropic`, so `anthropic-helper` fails the same way.

`utils` has a legal form but is vague, as are `helper` and `tools`. Overly generic names such as `documents`, `data` and `files` should be avoided too. They name a broad subject without telling anyone what the Skill does with it.

Pick a name that states the capability you are giving Claude, for example `analyzing-spreadsheets` or `testing-code`.